An application sending SMS or MMS messages through Telnyx may record a message as delivered when the message had been accepted. Working through that case calls for looking at delivery evidence. Among the offline diagnostics in the Telnyx AI plugin from the Claude marketplace, the one devoted to SMS and MMS delivery evidence and to this accepted-versus-delivered case is telnyx-messaging.